The developer of a warehouse inventory assistant wants daily token totals. The assistant runs on Claude Models on Google Cloud (Anthropic managed), and the examples he has seen send an `sk-ant-admin01-...` key to `https://api.anthropic.com`. He is unsure how that applies to his setup.

On this platform, the usage endpoint of the legacy Usage and Cost API, `/v1/organizations/usage_report/messages`, is called differently. The request goes through the organization-level base URL, and it uses Google Cloud credentials instead of an Admin API key.

Permission depends on the caller's IAM role. The only predefined IAM role that allows this call is `roles/claude.admin`, so if he relies on predefined roles, the identity running his script needs that one. The usage endpoint is the only Usage and Cost API endpoint available on this platform. For cost data, he can use the Usage and Cost Analytics API (beta) or the **Cost** page in the Claude Console.